# Design note: when Claude Code tells you an MCP server needs sign-in

Claude Code has two places that report a remote Model Context Protocol (MCP) server waiting for authentication: the `/mcp` list and a notice at startup. Both are tied to sign-ins the user can complete.

**The trigger.** A response of `401 Unauthorized` or `403 Forbidden` makes Claude Code mark a remote server as needing authentication. For a server the user hasn't signed in to, either code flags it in `/mcp`, where the OAuth flow can be completed.

**A 401 that raises no flag.** When claude.ai rejects the user's session token and a claude.ai connector gets a `401` for that reason, the connector stays unflagged. Re-authorizing the connector can't repair the login, so Claude Code displays the session-token-rejected state instead.

**What the startup notice counts.** The notice appears when one or more configured servers need authentication, which saves opening `/mcp` to find out. Its count covers only servers that can be signed in to from Claude Code. Before v2.1.218, the count also included claude.ai connectors that weren't connected in claude.ai, which can be connected only from claude.ai settings.

**How often it repeats.** Each server is announced once. At later launches the server is left out of the count, and it returns only after it has connected and then needs sign-in again. A launch without a notice therefore doesn't prove that every server is signed in. The `/mcp` command still lists every server that needs sign-in.